A communications writer has drafted a product launch post, and it goes to the legal team on Friday. His last draft bounced back twice over a claim with no support and a quote with no credit, and he wants to catch such problems earlier.

Claude Code is not limited to reviewing code. It can pre-review a document before a formal review. He names the file, the kinds of issue to look for, and who reads it next:

```text
review launch-post.md for unsupported claims, missing attributions, and brand-guideline issues and list anything I should fix before it goes to legal
```

The request is for a list of things to fix, so the writer makes the changes and then sends the post on to legal as planned. He replaces `launch-post.md` with the name of his own file.